An operations director sees that yesterday's equipment score came in at 62% and has to decide whom to pull into a meeting before the shift starts. The score alone cannot answer that. The daily-production-report skill in Claude for Manufacturing tells Claude never to report the composite OEE (availability × performance × quality) by itself and always to show the three components separately. It treats this as a done-when condition, not a presentation preference. The skill's reasoning is that a 62% caused by availability is a maintenance problem, while the same 62% caused by quality is a completely different meeting with different people in it. In its words, "The composite tells a plant manager the day was bad; the components tell them who to call."